# Comparison: Zoom's official Zoom Apps sample repositories

Zoom's official sample repositories for Zoom Apps depend on different releases of the Zoom Apps SDK, the `@zoom/appssdk` package. The migration guide in the zoom-apps-sdk skill of the partner-built Zoom plugin for Claude rates five of them. For context, the same guide recommends v0.16.26 or later as the latest stable release, written in package.json as `"@zoom/appssdk": "^0.16.26"`.

| Repository | SDK version | Status | Guide's note |
|---|---|---|---|
| zoomapps-sample-js | ^0.16.26 | Current | Best reference |
| zoomapps-serverless-vuejs | ^0.16.21 | Slightly outdated | Firebase pattern still valid |
| zoomapps-customlayout-js | ^0.16.8 | Outdated | Layers API may differ |
| zoomapps-texteditor-vuejs | ^0.16.7 | Outdated | Y.js pattern still valid |
| zoomapps-advancedsample-react | 0.16.0 | Outdated | Works but update recommended |

Only zoomapps-sample-js matches the recommended declaration, and it is the only one marked current. The guide singles it out as the best reference of the group.

An outdated label does not mean the same thing for each repository. Two of the older samples keep a pattern that the guide still considers valid: the Firebase pattern in zoomapps-serverless-vuejs, which is only slightly behind, and the Y.js pattern in zoomapps-texteditor-vuejs. The React sample, zoomapps-advancedsample-react, has the oldest listed version of the five; it works, though the guide recommends updating it. The caution for zoomapps-customlayout-js is specific to one API, since its Layers API may differ.